A backend developer wants his MCP server to answer "show me my jobs" and plans to group jobs by the caller's session.

SEP-2663 (created 2026-04-27), the Tasks Extension proposal for the Model Context Protocol, argues that the scope of `tasks/list` cannot be defined. Binding tasks to a session was once possible, but SEP-2567 removes sessions from the protocol, which takes away the grouping he had in mind. No other natural scope exists that a server can define on its own. Task IDs can be unguessable handles, and a server can recognize them one at a time, but it cannot reliably tell that two unrelated handles belong to the same caller without additional state. The extension's methods are `tasks/get`, `tasks/update`, and `tasks/cancel`. He should drop session-based grouping and verify his design against the current MCP specification and changelog.